**Reading the SDK v2 documentation as markdown**

To read a page of the v2 documentation for the MCP (Model Context Protocol) TypeScript SDK in markdown form, request its `.md` URL, since each page is also served that way. To find out which pages exist, start from the complete index. According to the SDK v2 guide in Anthropic's mcp-builder skill, that index is located at `https://ts.sdk.modelcontextprotocol.io/v2/llms.txt`.